**`has_more` and `next_page` in the token usage report**

`has_more` and `next_page` control pagination for the Claude API's beta endpoint `GET /v1/organizations/analytics/usage`, which is unavailable to organizations with HIPAA readiness enabled. When `has_more` is true, pass the opaque `next_page` cursor as the `page` parameter and leave every other parameter unchanged. When it is false, `next_page` is null. A cursor can expire after the underlying data refreshes; the request then returns HTTP 410, and pagination has to restart from the first page. Here `$NEXT_PAGE` holds the previous response's cursor:

```bash
curl -G https://api.anthropic.com/v1/organizations/analytics/usage \
    -H 'anthropic-version: 2026-10-21' \
    -H 'anthropic-beta: analytics-usage-cost-2026-08-24' \
    -H "Authorization: Bearer $ANTHROPIC_API_KEY" \
    -d 'starting_at=2026-09-01T00:00:00Z' \
    -d "page=$NEXT_PAGE"
```